**Q: Am I right that the "Asking CAISey" rules in Claude for Financial Advisors define the whole CAIS read, including which fields get filled and what status comes back?**

A: No, their scope is narrower. In Anthropic's Claude for Financial Advisors plugin, a read of CAIS asks CAISey, CAIS's assistant, about a client's alternative investments or a fund. The "Asking CAISey" rules in `providers/cais/ask-caisey.md` cover three things: how to word each question, which thread the question goes in, and what to do with the answers only CAISey gives. Everything else follows the read's own instructions. That includes the fields the read fills, the status it returns, and how it quotes what CAISey does not hold.